**Making Claude skills easier to deploy, discover and build**

Easier deployment, discovery and building of skills, the repeatable workflows that people teach Claude, was the stated aim of three changes Anthropic announced together. One let admins manage skills for a whole organization. Another gathered skills built by partners into a directory. The third was an open standard meant to let skills run on AI platforms beyond Claude. All three arrived on December 18, 2025, in Anthropic's announcement titled "Skills for organizations, partners, the ecosystem."